The demonstration-recording pattern, known as "Teach Mode" in Claude in Chrome, captures a person doing a task and feeds the recording back to Claude as context. Anthropic's May 13, 2026 guide, written for the Claude 4.6 family and Opus 4.7, says it helps in two ways. It improves reliability on workflows Claude can mostly handle but occasionally gets wrong, and it unlocks entirely new workflows Claude can't complete from a text prompt alone. Anthropic calls the idea straightforward to implement and says it adapts well to both browser and desktop environments.